**Q: My project lives under `/home`, which Claude Code's read block closes off for sandboxed commands. Won't my builds break? I figured our repo's `allowRead` entries would cover it.**

Your project stays reachable, but not because of those entries. When sandboxing is on and `permissions.blockReadsOutsideWorkingDirectories` is `true`, Claude Code first denies sandboxed commands read access to your home directory and roots such as `/home`, then re-opens four things:

- the working directories
- worktrees that Claude Code creates during the session
- the session's temp directory
- the parts of `~/.claude` that commands need, such as skills and plugins

As for `allowRead` and `allowWrite`, entries that come from repository settings are not counted for as long as the block is in force, so a repository can't use them to widen access.